ToolUniverse supports a continuous loop in human-AI collaboration. The loop has four parts: hypothesis generation, information-seeking tool calls, execution of research objectives, and refinement of internal models as new experimental data arrive and insights are generated. The ToolUniverse integration brings this scientific tool ecosystem to Claude as a desktop extension in the Claude Desktop App.